**My logging code looks for `id` after deleting a Claude Tag domain entry, like it does after creating one. What does the delete response really contain?**

The confirmation has a different shape from the entry itself. A domain entry, which is a Bundle's allow or block rule for hosts, comes back from creation with `"type": "bundle_domain"` and an `id`. A deletion returns this instead:

```json
{
  "type": "bundle_domain_deleted",
  "bundle_domain_id": "apr_01Tk7mWb4XcQ9dF2yLs8Vn3e"
}
```

Have your logger read `bundle_domain_id`, which holds the ID of the entry you removed, and treat the `bundle_domain_deleted` type as the confirmation. With the Python SDK, if you stored the result as `deleted`, the value is `deleted.bundle_domain_id`. This applies to the Claude Tag API, which is in beta and restricted to Claude Enterprise organizations.